The client an application uses decides how its Claude tools are declared in the Anthropic Python SDK's beta tool runner, which automates the tool-use loop. If it is the async client, the tool function is written with `async def` and decorated with `@beta_async_tool`. Otherwise an ordinary `def` function is paired with `@beta_tool`.

```python
@beta_tool
def calculate_sum(a: int, b: int) -> str: ...

# With the async client:
@beta_async_tool
async def calculate_sum(a: int, b: int) -> str: ...
```